`served_version_pinned` is a field on plugin objects in the Plugins API for Claude Enterprise organizations. When it is `true` and `served_version_id` holds a different ID from `latest_version_id`, the plugin is pinned to an earlier version:

```json
"served_version_id": "pluginver_01Km7tL4pR9xF5sU2zV3jP6q",
"served_version_pinned": true,
"latest_version_id": "pluginver_01Jd5sK2nQ8wE4rT6yU1iO3p"
```

Here members are served the version ending in `jP6q`. The newer one, ending in `iO3p`, is stored but not served.